`tool_reference_unresolved` is the value of `error.details.error_code` that the Claude API returns when a mid-conversation tool change names a tool that isn't declared in `tools`. The request fails with a 400 error. Mid-conversation tool changes are the beta feature in which `tool_addition` and `tool_removal` blocks, placed in a `role: "system"` message, offer or withdraw tools by reference, as in `{"type": "tool_reference", "name": "get_weather"}`.